# Decision guide: "This session belongs to another account" in Claude Code

Claude Code shows one of three messages when your sign-in changed after a conversation started: "This session belongs to another account", "This session belongs to another organization", or "This session belongs to another workspace". The question to settle first is which account should hold the history. Staying on your current sign-in means that account receives the conversation's history, including the files Claude read.

| What you want | Select | Result |
| :- | :- | :- |
| Go back to the original sign-in | **Change login** | You log in to the account and organization shown in the **Started as** row |
| Stay on the current sign-in and work in a copy | **Copy to … and continue** | Work goes on in a copy of the conversation |
| Stay on the current sign-in and keep the same conversation | **Continue, and don't ask again** | Work goes on in the original conversation |

Pick from the options that the dialog offers you. The second and third rows both hand the history to the current account; they differ in whether you work in a copy or in the original.

**The third row affects more than one session.** After **Continue, and don't ask again**, your other sessions from the original sign-in can also share their history with your current account, and Claude Code shows no dialog when that happens. Choose it only if that is acceptable for those other sessions as well.

**Getting the dialog back.** Open `~/.claude.json` and remove the `approvedAccountMoves` key. Claude Code then shows the dialog again.